**A Claude Code warning points to a settings file that isn't on disk**

Claude Code's full "is not matched by file permission checks" warning gives the faulty rule, a suggested replacement, and a parenthesized source showing where to make the fix. That source may be a settings file path or, for `--allowed-tools` and `--disallowed-tools`, the flag name. When the rule came from JSON passed inline to `--settings`, there is no file to edit, and you correct that JSON. The warning represents such an inline value with a nonexistent path of the form `claude-settings-<hash>.json`.